**Worked example: scoping a tech comp**

Consider a hypothetical request: an analyst asks Claude for a comparable company analysis ("comp"), a peer-comparison spreadsheet, of several big tech mega-caps. Claude is working under the comps-analysis skill from Anthropic's anthropics/financial-services repository, which has it settle four questions before building.

*Format.* The first question is "Do you have a preferred format or should I adapt the template style?" The analyst supplies a sheet from an earlier project. That decides the matter, because the skill gives user-provided examples and explicit preferences precedence over its own defaults in every case.

*Audience.* The skill's options are an investment committee, a board presentation, a quick reference or a detailed memo. Here it is an investment committee.

*Key question.* Among valuation, growth analysis, competitive positioning and efficiency, the analyst picks valuation.

*Context.* The candidates are M&A evaluation, an investment decision, sector benchmarking and a performance review. This job is an M&A evaluation.

The skill's guidance on adaptation now applies. Mega-caps call for different metrics than emerging SaaS startups would. Tech-sector metrics such as cloud ARR, enterprise customers or developer ecosystem should enter the sheet early. Because these companies are well known, the analysis may need less background and more delta analysis. The M&A setting also requires a different emphasis than ongoing portfolio monitoring.

Had the analyst asked about emerging SaaS startups for a quick reference, the metrics and presentation would differ. Clear structure, statistical rigor and transparent formulas would remain, since the skill's core principle holds those steady while execution varies by context. Its aim is "institutional-quality analysis, not institutional-looking templates".